**Briefing: finance-focused firms among the Claude Marketplace service partners**

The service partners page of the Claude Marketplace on claude.com is a directory of certified experts that an organization can bring in to roll Claude out across the whole organization. Its full list counts 420 partners, and each entry carries a tier label such as Global Premier, Preferred or Select. Three of the Select-tier entries center on finance, and each approaches it from a different side.

**10Clouds Financial Institutions** calls itself an enterprise AI company. Its clients are financial institutions and e-commerce organizations, and its stated job is helping them deploy Claude-powered solutions in production. The company points to two resources: AIConsole, its proprietary platform, and a team of 100+ AI, banking and technology experts. With these, it says, enterprises can launch AI agents, AI workflows and agentic commerce solutions at scale.

**28Stone Consulting** writes custom software for capital markets and financial services. The firm dates from 2011. Its projects run from electronic and hybrid trading platforms to the modernization and migration of legacy systems, and it serves the sell-side, the buy-side, market venues and brokers.

**Accordion** is listed as a financial consulting firm. It works with private equity sponsors and with the finance teams inside the portfolio companies of those sponsors.

Read side by side, the three listings describe Claude deployments for financial institutions and e-commerce organizations (10Clouds Financial Institutions), custom software for capital markets (28Stone Consulting) and financial consulting for private equity (Accordion). All three share the Select label.